**Test plan: a Go parser for Claude API limit headers**

This helper uses only Go's standard library. It reads one family of Claude API headers that share a prefix and end in `limit`, `remaining` and `reset`.

```go
func readFamily(h http.Header, prefix string) (limit, left int, reset time.Time, ok bool) {
	l, e1 := strconv.Atoi(h.Get(prefix + "limit"))
	r, e2 := strconv.Atoi(h.Get(prefix + "remaining"))
	t, e3 := time.Parse(time.RFC3339, h.Get(prefix+"reset"))
	return l, r, t, e1 == nil && e2 == nil && e3 == nil
}

func waitSeconds(h http.Header) (int, bool) {
	n, err := strconv.Atoi(h.Get("retry-after"))
	return n, err == nil
}
```

**Case 1, requests.** With prefix `anthropic-ratelimit-requests-`, expect the maximum requests for any rate limit period, the number still available before rate limiting, and the RFC 3339 moment of full replenishment.

**Case 2, output tokens.** With `anthropic-ratelimit-output-tokens-`, expect the same three roles measured in output tokens. Fixture values for `remaining` should be multiples of 1,000, because the API rounds that count to the nearest thousand.

**Case 3, Priority Tier.** Run `anthropic-priority-input-tokens-` and `anthropic-priority-output-tokens-`. Each gives the most Priority Tier tokens allowed in any period, a remaining count rounded to the nearest thousand, and an RFC 3339 replenishment time. These six headers are for Priority Tier only, so add a fixture without them and confirm that callers accept `ok == false`.

**Case 4, a 429 with `retry-after: 12`.** The caller must sleep 12 seconds, not milliseconds. A sooner retry might fail.

**Case 5, a 429 without `retry-after`.** Expect `false`. The spend-cap 429, returned on reaching the monthly spend cap, never carries the header, and it isn't guaranteed on other 429s, so the caller needs a separate path.